**Q: A colleague told me that having Claude start and test my web server only works in the Desktop app. I use Claude Code in VS Code, so am I stuck?**

You aren't stuck. The Claude Desktop app does bundle the ability to automatically start and test web servers in a built-in browser, so your colleague is right that the feature comes included there. However, you can set up something similar for Claude Code in the CLI or in VS Code by using the Claude Code Chrome extension, which you can download for Chrome or Edge at code.claude.com/docs/en/chrome. That leaves two routes: add the extension to your VS Code or CLI setup, or use the Desktop app directly.